**Worked Example: Resolving the Template's Placeholders**

In the NIH/FDA protocol template that accompanies the clinical-trial-protocol skill (`anthropics/healthcare`), example text marks needed insertions with angle brackets. Consider a hypothetical author working through three passages.

**Section 6.5.1, Rescue Medicine.** Her trial allows rescue therapy, so she cannot mark it not-applicable. She must list all medications, treatments and/or procedures that may be given as rescue therapy, with administration instructions. The example opens:

> The study site <will/will not> supply <specify type> rescue medication that will be <provided by the sponsor/obtained locally>. The following rescue medications may be used <specify name(s)>.

She picks "will" and "obtained locally," then enters the type and names. In the next paragraph she fills `<insert timeframe>`, the minimum delay, if possible, between giving the study intervention and using rescue medication. She keeps the requirement to record the date, time, name and dosage regimen.

**Section 7.1, Discontinuation of Study Intervention.** She inserts the intervention's name in the sentence saying that discontinuing it does not mean discontinuing the study, so that remaining procedures are completed per protocol. She retains two further statements. The investigator or qualified designee decides whether a clinically significant finding after enrollment, including changes from baseline, calls for a change in participant management. Any new clinically relevant finding is reported as an adverse event.

**Section 7.2, replacement.** The example already says that subjects who sign informed consent and are randomized but do not receive the intervention may be replaced. For subjects who consent, are randomized, receive it and later withdraw or are discontinued, it offers `<will>` or `<will not>` be replaced. She selects `<will not>`, though the template permits either choice.